**What must happen before an MCP extension's behavior is fixed**

Promising that behavior will not change within a protocol revision is a stronger commitment than Beta makes, so the Model Context Protocol (MCP) project wants proof first. An extension normally spends time in Beta, where people use it and problems cost little to correct, although the Core Maintainers may let it skip that step. They then judge its real usage, its independent implementations and its conformance in a second SEP review before granting the Stable stage. These rules and their reasons come from SEP-3392, created 2026-09-25.